Users in the EU have a designated point of contact, and an article at support.claude.com covers it. Anyone who wants to report a concern about compliance with the Australian DIS Standard has a separate article to consult, and online safety contacts are the subject of a third. All three are found in the Claude Help Center under "Privacy and legal".